**Configuring sessions dispatched from Claude Code's agent view**

To choose default permissions, model and effort for sessions dispatched from the agents view, Claude Code provides `--permission-mode`, `--model`, `--effort` and `--dangerously-skip-permissions`. Four further flags reach the dashboard itself as well as the background sessions it dispatches: `--add-dir`, `--settings`, `--mcp-config` and `--plugin-dir`. The changelog entry for version 2.1.143 lists all eight as options of the `claude agents` command.